**Proposals, content plans and win-back work without a command**

A business owner who needs a proposal, a content plan, or a way to recover lapsed buyers can simply ask for it. Saying "win back customers who stopped buying" covers the last of these, while "plan next week's content" and "turn this into a proposal" cover the other two. Such plain-language requests for growing the business are accepted, alongside slash commands, by the Claude for Small Business plugin.